**Case analysis: trust when users can't read the code**

**The problem.** Lovable lets people build software by describing it in conversation. According to Anthropic's customer case study, its users often can't read the resulting code, so they are trusting the output to work.

**Who relies on the output.** The case study's examples involve real operations. Alan, a non-technical founder, wanted to fix healthcare staffing, and in five months he built an AI-powered staffing platform on Lovable that was generating a million dollars in revenue. In the Amazon jungle, Doctors Without Borders staff handle scheduling and inventory with software that they made themselves and adjust as they use it. A coordination platform set up by a team in Portugal was meant for quick response to multiple weather emergencies.

**Lovable's check.** The company tests every new Claude release with one evaluation, the same one it has run from the start. The measure is how often the system hits a wall and produces a bad app, and two outcomes count:

- The app is broken.
- The app isn't what the user asked for.

**The CEO's view.** Anton Osika, Lovable's CEO and co-founder, treats earning users' trust as the harder and more durable goal. "Something that I think is very, very rare in AI is a trusted brand that people love and keep coming back to," he said. "To have that trusted brand, that's not something that you magically achieve." The name Lovable comes from a related belief of his, that software should be about human emotions and about creating products that really delight.